**Q: Where does the `elst_` ID come from? I need one for EFS onboarding on Amazon Bedrock. Python, please.**

An ID starting with `elst_` identifies a version of Anthropic's eligibility list for Enterprise Frontier Safeguards (EFS). Platforms on Amazon Bedrock run the same eligibility check as on Claude Platform. Ask for the newest list through the beta namespace of the Anthropic Python SDK, passing the policy `efs_edc_20261119` and a limit of 1:

```python
import anthropic

client = anthropic.Anthropic()

page = client.beta.user_profiles.eligibility_lists.list(
    policy="efs_edc_20261119",
    limit=1,
)

for version in page.data:
    print(version.id, version.file.size_bytes, version.file.sha256)
```

Each entry in `page.data` carries `id`, `file.size_bytes` and `file.sha256`. The `id` is the value you use when you attest to the end customer's eligibility on their user profile.